**Q: Just confirming before I set this up: a channel scope for @Claude doesn't get the memory from its workspace or org agent, does it?**

Correct, it does not. @Claude memory is per agent scope and never inherited. An agent scope is a configuration overlay bound to a Slack surface, either a whole workspace or a single channel, and each one has its own isolated memory store. The `config-guide` skill of the claude-tag-troubleshoot plugin lists memory this way in its inheritance table. That makes memory unlike fields such as skills, plugins and custom instructions, which flow down from parent scopes. A channel agent scope picks up its parents' skills, but the memory kept by the workspace agent scope stays separate from the channel scope's store.